A form at his identity provider asks Dmitri for the address to which users return after signing in. He is testing a remote Model Context Protocol (MCP) server from the browser and doesn't know what to enter.

For the MCP Inspector's web client, the OAuth callback URL is `<origin you opened the Inspector at>/oauth/callback`, by default:

```
http://127.0.0.1:6274/oauth/callback
```

The web client listens on its own URL because the main app server already has an HTTP listener. Dmitri's safest move is to copy the exact value from the **Redirect URI** field in Server Settings. The callback always follows the page's origin, so opening the Inspector at `localhost` produces a different redirect URI from opening it at `127.0.0.1`. He should open the Inspector at the same origin that he registered. The Inspector's CLI and TUI use a separate callback URL.